End-to-end tests for web, mobile, desktop and Electron apps can be written, migrated, run and debugged with an item in a Claude marketplace plugin whose approach combines agent.act goals with locator assertions. Its listing adds that the same item drives apps live over e2e mcp. That item is e2e, which is included in the E2e plugin at claude.com/marketplace/plugins/e2e.